In the Claude API task-time equation, every term points to a way of finishing sooner. The equation is approximate: task time = calls × time to first token + output tokens ÷ output speed + everything else. Its first product shrinks with fewer calls or with a shorter time to first token, the delay before a response starts. Its quotient shrinks with fewer output tokens or with faster output. Its last term shrinks when less time is spent outside the model. That makes five ways in total to shorten a task built on the Claude API.